A C++ programmer who usually works on embedded devices is starting his first Zoom project: a Linux program that will listen to meetings. He has an empty file and wants to know what has to run before anything else.

The "Transcription Bot (Linux)" guide in the partner-built Zoom plugin for Claude initializes the Zoom Meeting SDK for Linux this way:

```cpp
#include "zoom_sdk.h"
#include <glib.h>

USING_ZOOM_SDK_NAMESPACE

InitParam init_params;
init_params.strWebDomain = "https://zoom.us";
init_params.enableLogByDefault = true;
init_params.rawdataOpts.audioRawDataMemoryMode = ZoomSDKRawDataMemoryModeHeap;

SDKError err = InitSDK(init_params);
if (err != SDKERR_SUCCESS) {
    std::cerr << "InitSDK failed: " << err << std::endl;
    return 1;
}
```

`InitParam` holds the startup settings: the web domain, logging turned on by default, and heap mode for raw audio data memory. `InitSDK(init_params)` returns an `SDKError`. Anything other than `SDKERR_SUCCESS` makes the sample print the error and return 1, so authentication with the JWT token happens only after a successful start.